Most vault calls that fail from a `limited` cloud sandbox in Claude Managed Agents (beta) answer with 403, but one answers 400 when the session's organization owns the key. If another organization owns the key, that same call may return 400 or 403, so error handling has to expect both codes. The rejection is in effect already, ahead of December 14, 2026. The call in question is the request that validates an `mcp_oauth` vault credential.